Developers looking for the documentation of the Zoom Meeting SDK on iOS have two addresses to use: https://marketplacefront.zoom.us/sdk/meeting/ios/annotated.html for the API reference and https://developers.zoom.us/docs/meeting-sdk/ios/ for the docs. Both links are recorded in the iOS Reference Map, which ships with the Zoom plugin. That partner-built Claude plugin, meant for planning, building and debugging Zoom integrations, is found in the GitHub repository anthropics/knowledge-work-plugins.